**A scripted run that halts after a key change**

Leon's nightly job uses `claude -p` to continue an earlier session. His team swapped the job to a different API key, and the run stopped instead of carrying on.

Claude Code 2.1.341 (December 9, 2026) changed `claude -p` to stop before continuing a session that belongs to another account or API key. The change was still rolling out at that release, so it may not have reached every setup at once.

When the switch is intended, either of two options lets the run continue. Leon can add this flag to his existing `claude -p` command:

```
--allow-account-switch
```

Or he can set this environment variable for the job:

```
CLAUDE_CODE_DISABLE_ACCOUNT_DIALOG=1
```